**Q: I'm new to MCP events. There are three ways to receive them, so do I need three parsers?**

One event shape serves all three. The MCP Events extension (SEP-3415, Final, created 2026-10-05) calls it an `EventOccurrence`, and it appears as each entry in an `events/poll` result's `events[]`, as the params of `notifications/events/event` in push delivery, and as the body of a webhook event delivery.

Two mode-specific differences need handling. Push notifications additionally carry the stream's subscription ID in `_meta`. Webhook delivery also sends control bodies that are not events, so your callback endpoint cannot assume that every POST body is an `EventOccurrence`. The optional per-event `cursor` field is used in push and webhook only, because poll returns its cursor at the response level.